Ingrid develops software for a music academy. She would like each student to enter the embedded lesson carrying the academy's own student number, and one teacher wants permission to record lessons locally.

Two optional parameters of `ZoomMtg.join()` in the Zoom Meeting SDK Web Client View address these wishes, as the Zoom plugin's Client View skill documents. `customerKey` is a string holding a custom ID, with a maximum of 36 characters. `recordingToken` is a string that gives local recording permission.

Ingrid checks that her student numbers fit within 36 characters. Neither field is required, and the skill warns that passing `undefined` for some optional fields can cause runtime join errors, so she adds them to `joinPayload`, her object of join parameters, only when values exist:

```javascript
if (customerKey) joinPayload.customerKey = customerKey;
if (recordingToken) joinPayload.recordingToken = recordingToken;

ZoomMtg.join(joinPayload);
```